The handler logs at a film production company showed every check on employees' Claude prompts finishing in about 4.8 seconds, yet some checks were still recorded as timed out. The developer had measured only the scanning code.

This service is an AI security server for Inference hooks, a feature limited to Claude Enterprise organizations in which Anthropic sends each governed request to an HTTPS service for an allow or deny verdict. The verdict timeout is set by the organization's administrator, anywhere from 1 to 10,000ms, and defaults to 5,000ms. That clock runs over the whole exchange: opening the connection, the TLS handshake, sending the request and receiving the response. A 4.8-second scan therefore leaves about 200ms for everything else. The developer can speed up the scan or ask the administrator for a higher value. Tool call frames are held to this same timeout.